**How a new task in a Cowork project knows last week's decisions**

A task started inside a Claude Cowork project, the workspace for a stream of work such as a client account, can begin already aware of what was decided last week, where the client stands and what remains unresolved. Nobody has to type this record in, because Claude gathers the knowledge gradually from the earlier conversations in that project. This accumulated knowledge is the project's memory.